**Q: Hi all, slightly lost. A vendor gave us the URL of their MCP server, which anyone can reach over the internet, and I want my coworkers to use it in claude.ai. Someone mentioned tunnels?**

For this server, what you want is a custom connector in claude.ai. When a Model Context Protocol (MCP) server is already reachable from the internet, claude.ai connects to it directly, and you can add the custom connector by URL.

The tunnels your colleague mentioned are MCP tunnels, which give Claude a path to an MCP server inside a private network. They're available in Claude Enterprise through your Anthropic account team, and they suit a server that can't have a public endpoint. Your vendor's server already has one.